**Questions about tool and MCP restrictions sent by a Claude Desktop bootstrap server**

A bootstrap server is the HTTPS endpoint from which Claude Desktop fetches a user's configuration.

*Does changing `disabledBuiltinTools` force a restart?*
In Claude Desktop 20.24353.0 or later it doesn't, unless the same response changes a setting that needs one. That rule also covers `organizationInstructions`, `defaultModel`, `isLocalDevMcpEnabled`, `isDesktopExtensionEnabled`, `isDesktopExtensionSignatureRequired`, the sensitivity labels of the local Microsoft 365 connector, and many changes to managed MCP servers.

*Are there exceptions on those versions?*
There are two. Turning off local MCP servers or extensions while a Code session has work running still produces a restart prompt. A change to `sshHostAllowlist` needs no restart, except when the key is removed or the list is emptied.

*Do blocked tools come back at launch, before the server answers?*
The device saves a small record from the last response it applied, and that record can hold the tools and rules blocked by `disabledBuiltinTools`. The saved list is used if the device's own configuration leaves the key unset. The record can also carry `skipWebFetchPreflight` set to `true` and some restrictions from a response that awaits a restart.

*Why is Web Fetch off right after launch?*
The record may hold a mark that the organization's own MCP server handles Web Fetch. The tool stays off until a response is applied, unless the device's configuration sets `managedMcpServers`.

*Why do previews in Code sessions act as though no hosts are allowed?*
A mark that `allowedEgressHosts` limits hosts makes the app treat the list as empty for those previews until it applies a response. A device that sets `allowedEgressHosts` itself is exempt.